To have Claude Code run your own function when a tool is called or the spinner is drawn, you need code that names those events, a file pointing to that code, and a plugin manifest. The code is the hooks module, `hooks/register.js`. The pointer is `hooks/hooks.json`, and the manifest is `.claude-plugin/plugin.json`. The functions registered this way are event handlers known as hooks. A plugin built from these three files is a small mod.